**Are tool names in web_fetch URL filters case-insensitive?**

*I assumed capitalization wouldn't matter. My custom tool is `lookup_order`, and I wrote `Lookup_Order` in the web_fetch URL filter of my Claude Managed Agents agent. Is that the same name?*

It is a different name. In the `only` and `except` lists under web_fetch's `url_sources`, which control whose results supply URLs the agent may fetch, each `tool_reference` name is compared exactly, and uppercase and lowercase letters do not match each other. Copy the spelling from the tool's definition:

```json
{"type": "only", "tools": [{"type": "tool_reference", "name": "lookup_order"}]}
```

A name can be 1 to 128 characters long. In `client_tool_results`, it must also belong to a custom tool in the same `tools` array. The Create Agent endpoint, `POST /v1/agents`, is in beta and needs `managed-agents-2026-04-01` in the `anthropic-beta` header.